The written-consent skill in Anthropic's corporate-legal plugin (anthropics/claude-for-legal) tells Claude to check `## Matter workspaces` in the practice-level CLAUDE.md. If `Enabled` is `✗`, which is the default for in-house users, the skill works from practice-level context only. If workspaces are enabled but no matter is active, Claude is told to ask which matter the consent is for. The user can answer by running this command or by saying `practice-level`:

```
/corporate-legal:matter-workspace switch <slug>
```